**Spend that comes from consultations rather than threads**

A capped multiagent session in Claude Managed Agents (beta) can approach its limit sooner than thread activity alone suggests if the agent also consults an advisor. Those consultations have no separate allowance: they draw on the one session budget and are costed at the rates of the advisor's own model. Because the platform has to price them, it checks that model when the budgeted session is created and returns status 400 if there is no public list price for the advisor named in the agent's multiagent configuration.